Noor manages marketing for a chain of dental clinics. An editor has just sent her a finished video, and she has several chores ahead: get the file into her ad account, see where it could air, find the towns she serves, adjust an existing campaign and settle a how-to question.

The Vibe.co connection for Claude handles each of these in conversation. Vibe.co is a self-serve streaming TV platform, and beyond reporting and audience targeting, its connection lets Claude build and edit campaigns and strategies, upload video creatives (the ads themselves), browse TV inventory, search locations and get answers from the Vibe help center.

So Noor can ask Claude to upload the video, browse the TV inventory, search for her locations, edit the campaign and look up her question. Changing a campaign's budget always asks for her approval first.